**Budgeting ops time for a Claude Managed Agents project**

*My manager wants an estimate of how many servers and how much orchestration code we'll maintain if we adopt Claude Managed Agents. What should I tell her?*

Tell her that your share of the work is defining the agent. Claude Managed Agents is a hosted product: Anthropic operates the agent loop, the sandbox where tools execute and the infrastructure beneath both. Your team describes the agent's tools, skills, model and system prompt, plus the environment it runs in.

One choice changes the estimate. If you pick a `self_hosted` environment, tool execution moves to a worker that you run yourself, so that worker becomes yours to operate.